For custom integrations and batch processing, the best-suited way to pay is per token, with the total depending on which model is used. That is the recommendation of the Claude Code ROI guide in the anthropics/claude-code-monitoring-guide repository, which calls this option API usage. In the guide's table, its monthly cost appears as "Variable by model" and its usage limit as "Pay-per-token", unlike the fixed monthly prices shown for the Claude Pro and Claude Max subscriptions.